Checking that Infor M3 is connected does not require the Claude for Manufacturing plugin to read any business data. The test asks M3 only about the user who is signed in, and the reply holds that user's `Company`, `Division`, `Facility` and `Warehouse`. The M3 call designated for this check, in the plugin's shared file `erp-connectors.md`, is `MNS150MI_GetUserData_CurrentUser`.